Developers debugging a Zoom Virtual Agent integration can find five recurring failures collected in one place: an SDK that is not ready, a configured campaign that never appears, logins that fail over a subdomain, inconsistent loading of the script tag, and calls to a deprecated URL command. That collection is titled "Common Drift and Breaks". It belongs to the troubleshooting folder of the virtual-agent skill in the Zoom plugin for Claude, found at `partner-built/zoom-plugin` in the anthropics/knowledge-work-plugins repository on GitHub.